**What is the "React Native Video Sessions" page in the Zoom plugin for Claude?**

It is a use case inside the `general` skill of the partner-built Zoom plugin, which lives in Anthropic's `knowledge-work-plugins` GitHub repository. The plugin as a whole helps Claude plan, build and debug Zoom integrations. This particular use case describes a flow for building custom mobile video session products in React Native, and it covers when to choose that flow, which skills to chain and the typical steps of the app. The file is `partner-built/zoom-plugin/skills/general/use-cases/react-native-video-sessions.md`, and its opening instruction reads: "Use this flow for custom mobile video session products in React Native."